**Effort settings that seem to be ignored before version 20.24353.0**

On Amazon Bedrock or Google Cloud's Agent Platform, a Claude Desktop on third-party (3P) release older than 20.24353.0 might send no effort level at all for a model whose ID it can't match to a specific Claude model. When that happens, the cap in `maxEffort` and the starting level in `defaultModelEffort` change nothing. To get both settings working, name the Claude model behind the ID by adding `behavesAs` to the model's `inferenceModels` entry.